**Who tested Claude Duet first, and what changed because of the preview?**

Anthropic opened the research preview of Claude Duet, its proactive agent for work, to startups, founders, and small businesses first, then expanded to more users and countries. The company said those early users helped it hone the agent's judgment. According to Anthropic, what it learned shaped the version released on December 10, 2026 in four ways: Claude Duet finishes more of the work, interrupts you less often, integrates more deeply with other Claude products, and shows you more of what it's doing.